**The Multi Round-Trip Requests sequence, step by step**

The Multi Round-Trip Requests sequence in the Model Context Protocol (MCP) specification, revision 2026-07-28, is illustrated with four messages:

1. The client sends a request with id 1.
2. The server returns an `InputRequiredResult` containing `inputRequests`.
3. The client sends a new request with id 2, carrying the original params plus `inputResponses`.
4. The server returns the response.

The retried request has a different JSON-RPC id from the first one.